**What `oidc.use_proxy: true` needs from the proxy**

With `use_proxy: true` in the `oidc` section of `gateway.yaml` (v2.1.227 or later), the Claude apps gateway resolves each identity provider hostname itself and asks the forward proxy for that address. The proxy must therefore allow `CONNECT` to the IP address of the issuer and of every host the discovery document names. Allow the gateway's other outbound requests in the proxy too, such as upstreams, telemetry and Google group lookups. Under proxy-only egress, the gateway sends hostnames unresolved instead.